**Async tools in the Anthropic Python SDK**

Async tools were added to the Anthropic Python SDK in version 2.19.0, released on 2026-12-09. The feature brought three new names to the API surface: a `status` field on tool results, a tool called `wait_20261101`, and the capability entry `capabilities.async_tools`. The same release also gave Claude Managed Agents an `async_tools` field on sessions and deployments.